**Q: I assumed web fetch in the Claude API beta reuses the same six error codes as web search. Can I share one enum between them?**

That assumption is mistaken: web fetch has a different and longer list. Its type in the beta Messages reference, `BetaWebFetchToolResultErrorCode`, has ten values. Three of them are `invalid_tool_input`, `url_too_long` and `url_not_allowed`, and there are seven more.

The web search type, `BetaWebSearchToolResultErrorCode`, has six values. The code `invalid_tool_input` appears in both types, while `url_too_long` and `url_not_allowed` are absent from the web search list. An enum holding only the six web search codes would miss those web fetch errors.